Tier 1 of an eval case-set audit is a short script that loads every case in a Claude API evaluation suite and reports:

- the exact- and near-duplicate rate
- label or category balance
- prompt-length and expected-answer-length distributions
- schema validity and missing-field counts
- obviously malformed rows

The script is cheap and exhaustive. It catches skew, duplicates, truncation and broken rows regardless of how large the set is.